**We run Claude Tag sessions in an environment we host ourselves. Will our Bundle's allow and block entries be enforced there automatically?**

Only under one condition: the sessions in your environment must route their requests through an Agent Proxy. Domain entries, the allow and block rules you add to a Bundle with the Claude Tag API (beta, Claude Enterprise organizations only), act solely on traffic that passes through such a proxy. If your self-hosted sessions don't use one, the entries have no effect on them. You can operate the proxy yourself, and the Claude Code documentation covers that setup at https://code.claude.com/docs/en/self-hosted-agent-proxy.